**When does a manual Claude tool loop stop?**

One round of tool results is not necessarily the end. After receiving results, Claude may respond with further calls, and code written without the SDK's tool runner has to run those tools and reply again. The exit test is the response's `stop_reason`: keep cycling while it reads `tool_use`, and handle any other value separately. On every pass, the Claude API request that carries the results resends the same `tools` used in the opening request.